`mcp-tunnel-setup` is the pre-install hook Job that runs the setup component when an MCP tunnel on Claude Platform (research preview) is installed with Helm. On failure the Job is left behind for inspection:

```bash
kubectl logs job/mcp-tunnel-setup -n mcp-tunnel
```

Helm doesn't manage hook resources, so delete the Job before retrying:

```bash
helm uninstall mcp-tunnel -n mcp-tunnel
kubectl -n mcp-tunnel delete job mcp-tunnel-setup
```